The `from_directory` example in the Anthropic Terraform provider's `anthropic_skill` documentation publishes every file under `runbooks/` as a Claude skill. It uses a `dynamic "file"` block that iterates over a `fileset` call and sets `path` and `source` for each file found. The directory's name must match the `name` in `runbooks/SKILL.md`.

```terraform
resource "anthropic_skill" "from_directory" {
  dynamic "file" {
    for_each = fileset(path.module, "runbooks/**")
    content {
      path   = file.value
      source = "${path.module}/${file.value}"
    }
  }
}
```